A developer for a fitness studio notices that the instructor often enters her Zoom classes a few minutes late. He wants to know whether his automated helper can get in before she does.

According to the Zoom plugin's Meeting SDK Bot (Linux) guide, that depends on the bot type. A Meeting SDK bot joins with an OBF token, acting "on behalf of" a user, and the owner of that token must be present for the join to work. Retry logic is therefore required: the bot retries at a configurable interval until the owner joins and stops after a set number of attempts.

An RTMS bot, the invisible read-only alternative, has no dependency on participants. The guide lists retry logic as not applicable to it because it is webhook-based. If the developer uses the instructor's OBF token, his Meeting SDK bot must wait for her.